**Filing a report while Claude is still responding**

Claude Code normally queues a command sent mid-response and runs it after the current turn finishes. The bug report dialog does not wait: it appears right away when you type `/bug`. If the dialog shows up only once the turn has ended, that matches versions earlier than v2.1.232, which held the command in the queue. On versions earlier than v2.1.212, typing `/bug` or `/share` ran `/feedback`, because both names were then its aliases.